**Changing Claude's independence partway through a Claude Science chat**

You might begin an analysis wanting Claude to ask before new tools or sites, then decide later to let it continue without questions at each step. Claude Science, the plugins and interactive viewers inside Claude, allows that switch whenever you like. Whichever choice is active covers the entire conversation. The control involved is the permission setting in the message box, and in this example you would move it from **Manual** to **Auto**, under which automated safety checks precede most actions.